**Q: How can I tell from Terraform whether a Claude model will take tool results that are still in progress? And what happens if it won't?**

Check `capabilities.async_tools` on the model's item in the `anthropic_models` data source of the Anthropic Terraform provider. It tells you whether the model accepts async tools, a term that covers three things: the `wait_20261101` tool, a `tool_result` whose `status` is `running`, and later results for the same tool call.

The attribute contains a Boolean called `supported`. When `supported` is false, a request that uses any one of those three gets a 400 from that model. A single in-progress `tool_result` with `status` set to `running` is enough to cause that error.